**Q: So my posts are sitting in HubSpot now thanks to the canva-creator skill. Do I have to come back and press a button to send them? And what if I spot a typo tomorrow?**

No button is needed, because staged posts publish automatically. You can also fix the typo in HubSpot as long as the post's send time hasn't arrived. The canva-creator skill in Anthropic's small-business plugin instructs Claude to tell you both things once the HubSpot social posts are staged. The wording in its HubSpot staging reference is: "Posts are scheduled and will publish automatically. You can cancel or edit any post in HubSpot before the send time."